**Leaf certificate keys and cache in srt**

TLS termination in Anthropic Sandbox Runtime (srt), enabled with `network.tlsTerminate`, mints leaf certificates, the per-host certificates that its proxy presents to sandboxed clients. These certificates do not each get a key of their own: they share one key per CA (certificate authority). The proxy keeps the leaf certificates of the 256 most recently used host names.